**Lab exercise: one search term, four repositories**

*Goal.* Locate the beta Managed Agents bindings in the Java, C#, PHP and Rust SDKs from Anthropic. A binding is the class, method, namespace or field through which an SDK exposes part of the Claude API. Here the API parts are `/v1/agents`, `/v1/sessions`, `/v1/environments` and their related resources, which the SDKs support in beta.

*Setup.* Clone the four repositories and search them:

```bash
for lang in java csharp php rust; do
  git clone https://github.com/anthropics/anthropic-sdk-$lang
done
grep -rl BetaManagedAgents anthropic-sdk-*
```

*What to expect.* The prefix is common to all four languages, but it labels somewhat different things.

| Repository | `BetaManagedAgents*` names | Also note |
| --- | --- | --- |
| `anthropic-sdk-java` | classes and builders | agents are reached with `client.beta().agents()` |
| `anthropic-sdk-csharp` | types | the SDK is distributed as a NuGet package |
| `anthropic-sdk-php` | parameter classes | agents are reached with `$client->beta->agents` |
| `anthropic-sdk-rust` | types | agents are reached with `client.beta().agents()` |

*Follow-up questions.*

1. Which two of these SDKs write the path to agents identically? Java and Rust do, since both chain `beta()` and `agents()` as method calls.
2. Where do you read a Rust method signature? The Rust repository lists signatures in `api.md`.
3. How does PHP differ from the Java form? It uses arrows and no parentheses: `$client->beta->agents`.
4. What if the prefix does not turn up the method that you need? Search for `beta.agents`, `beta.sessions`, or the way that language writes the same namespace.